`MIGRATION.md` in the `anthropics/anthropic-sdk-python` repository is the upgrade guide for taking the Anthropic Python SDK from version 0.x to version 1.x. It sits on the repository's `main` branch on GitHub and is the authoritative change list for that major-version move. Its address is:

```
https://github.com/anthropics/anthropic-sdk-python/blob/main/MIGRATION.md
```